**Limits on user profiles**

User profiles, the opaque IDs that platforms building on Claude create for their end customers, have no cap on quantity: an organization can hold any number of them. Creating profiles is rate limited, however. A platform that plans to create profiles for a large number of existing customers should contact its account team first.